`bond_future_price` calculates pricing and analytics for bond futures on LSEG's LFA MCP Server. Its output has five parts: fair value, cheapest-to-deliver identification, the delivery basket, conversion factors and contract DV01 (the contract's sensitivity to a one-basis-point yield move). The LSEG Financial Analytics Plugin lists it alongside `bond_price` in the Bond Pricing category, whose placeholder is `~~bond-pricing`.